Before launch, the maker of a fantasy football assistant sizes the spending limit for each scouting run by estimating tokens alone. In testing, runs pause earlier than that estimate predicts.

A session budget in Claude Managed Agents is compared against the session's list cost, which has three parts:

- model tokens, at each served model's list price
- web searches, at $10 per 1,000
- session running time, at $0.08/hour

A scouting run that makes 200 web searches over three hours of running time accrues $2.00 for searches and $0.24 for time before any tokens are counted. The cap in `max_list_cost.amount`, written in cents (`"500"` is $5), should leave room for all three parts.

List cost is also not the contracted price. If the company later negotiates discounts, the session still hits its cap when the list-price total does, and the billed spend may be lower than that figure.